**The settings behind a regulatory feed check**

Checking regulatory feeds for a particular lawyer depends on four settings: which regulators are on the watchlist, what materiality threshold filters the results, how the feeds are configured, and, only when the user has set one, the path where the digest goes. In Anthropic's claude-for-legal repository these are read from `~/.claude/plugins/config/claude-for-legal/regulatory-legal/CLAUDE.md`. Loading that file is the first instruction given to Claude by the `reg-feed-watcher` skill of the regulatory-legal plugin.